The audit template of the design-system skill, in Anthropic's Design plugin, has five parts. It opens with a summary line:

```markdown
**Components reviewed:** [X] | **Issues found:** [X] | **Score:** [X/100]
```

A naming consistency table follows, recommending a standard to adopt for each issue. After it come a token coverage table and a component completeness table. The report closes with three priority actions, the first of which is the most impactful improvement.